Hooks already defined for a project in Claude Code sit in a `hooks` object within `.claude/settings.json` or `.claude/settings.local.json`. Carrying them into a plugin is a matter of copying, because both places share one format. Run `mkdir -p my-plugin/hooks` in the project root, then paste the whole `hooks` object into a new file in that directory. For a plugin named `my-plugin`, the file that receives it is `my-plugin/hooks/hooks.json`.